Bills, invoices and bank transactions are the three parts listed beside Xero in a sample close packet, to show what that ledger's register was put together from. The listing follows a two-step rule: identify the ledger behind the close, and, if its register was assembled from parts, spell those parts out. Claude gets this rule from the month-end-prep skill, which belongs to Anthropic's Small Business plugin.